`io.modelcontextprotocol/clientCapabilities`, a key under `_meta` in request params, holds a Model Context Protocol (MCP) client's per-request capabilities. SEP-3415 (created 2026-10-05, for protocol revision `2026-07-28` and later) says a client MAY list the Events identifier there, mapped to an empty settings object, to show that it understands the Events extension for subscribing to upstream occurrences:

```jsonc
{
  // Other request fields...
  "params": {
    "_meta": {
      "io.modelcontextprotocol/clientCapabilities": {
        "extensions": {
          "io.modelcontextprotocol/events": {},
        },
      },
    },
  },
}
```